**Headers of Get Eligibility List**

Get Eligibility List, a beta Claude API endpoint that reads one eligibility list version and is limited to Anthropic-approved platforms, accepts three optional headers. `anthropic-version` is a string, `anthropic-beta` is an array of AnthropicBeta values, and `anthropic-workspace-id` is a string. Example requests to the endpoint send these two values:

```
anthropic-version: 2026-10-21
anthropic-beta: platform-efs-attestation-2026-11-05
```